**Recovering from a closed Zoom RTMS socket**

Five is the retry limit in the Zoom plugin's example for recovering a closed Zoom RTMS (Realtime Media Streams) WebSocket. The wait before each retry grows by exponential backoff, doubling every time, and is computed in milliseconds on the `close` event:

```javascript
const delay = Math.pow(2, this.reconnectAttempts) * 1000;
setTimeout(() => this.connect(), delay);
this.reconnectAttempts++;
```

A successful `open` sets `reconnectAttempts` back to 0 and calls `this.authenticate()`, so every new connection is authenticated. The plugin, published in Anthropic's knowledge-work-plugins repository, wraps this logic in a class named `RTMSClient`.